**In the Description-Discernment loop, what does "Description" mean?**

Description is communicating your vision so the model can act on it. Claude Academy's "AI Fluency for K-12 Educators" course frames it as describing what good looks like, through clear, specific prompting that turns the picture in your head into terms a model can work with.

It is one half of the loop, in which you describe, the model responds, you judge the result (that half is called Discernment), and you describe again. A teacher asking for a practice set is using Description when the prompt spells out what a good set would look like for that class instead of naming only the topic.